Claude Fable 5 is, in general, more capable than prior models on almost all tasks. Its particular strength is end-to-end work, meaning a whole job carried from beginning to completion, on a scale that would take a person hours, days, or weeks. The model also takes on problems that earlier models could not manage because they were too ambiguous, too long-running, or too complex.